**I'm new to reviewing our Claude activity logs and just found `org_cowork_mcp_always_allow_enabled`. Does this mean Claude can now use any connector with no approval whatsoever?**

Not quite. That entry in the Claude Compliance API activity feed (`GET /v1/compliance/activities`) shows that the "Always allow" option for connector tools in Cowork was enabled for your organization. With the option on, a member can approve a connector tool that can make changes one time and allow its later uses automatically. The member's initial approval still happens; what goes away is the repeated prompt for later uses of that tool.

The setting concerns only connector tools that can make changes. Read-only connector tools are not affected by it. The matching object in the response is `OrgCoworkMcpAlwaysAllowEnabled`.